**What is the `signature_delta` at the end of a thinking block?**

*Streaming Claude with thinking. I see two delta types in one block. What's each for?*

In a Messages API stream, `thinking_delta` deltas deliver the text of the block's `thinking` field. The `signature_delta` comes right before `content_block_stop`, and its `signature` field holds the value that the API uses to check the block's integrity.

```sse
event: content_block_delta
data: {"type": "content_block_delta", "index": 0, "delta": {"type": "thinking_delta", "thinking": "I need to find the GCD of 1071 and 462 using the Euclidean algorithm.\n\n1071 = 2 × 462 + 147"}}

event: content_block_delta
data: {"type": "content_block_delta", "index": 0, "delta": {"type": "signature_delta", "signature": "EqQBCgIYAhIM1gbcDa9GJwZA2b3hGgxBdjrkzLoky3dl1pkiMOYds..."}}
```

Both travel inside `content_block_delta` events, so check `delta.type` to tell them apart.